**Surely the `organization` variant in `anthropic_effective_spend_limits` has an organization ID inside it, the way `workspace` has `workspace_id`?**

No, the schema lists no nested attributes for it. In this data source of the Anthropic Terraform provider, currently a public beta, two of the seven variants are empty: `organization` and `usage_tier`. That is true under `items.scope` and under `items.source`, the two read-only attributes on each row of `items` that share those variants. The other five variants (`organization_service`, `rbac_group`, `seat_tier`, `user` and `workspace`) each list one read-only String. A configuration should therefore not expect an ID inside `items.scope.organization` or a tier name inside `items.source.usage_tier`, because the documented schema shows no such fields.